Teams planning a production launch around sign-in with Claude or Linked billing should weigh two warnings first: the software might not be suitable for production, and the endpoints, parameters and behavior they build against can shift before the beta ends. The governing terms are a pair, namely the team's agreement with Anthropic (the Commercial Terms of Service are one example) plus the Service Specific Terms. All of this follows from the prerelease status of Claude Platform OAuth, which Anthropic labels a Beta Service.